**What's with all the `calc(10em / 14)` values in the Claude button CSS? Do I recompute them to resize it?**

Leave them alone. In the CSS for the Claude Platform OAuth buttons (sign-in and Linked billing), each scalable size is written as `calc(Nem / 14)`, where N is that size in pixels when the text is 14 pixels. So `gap: calc(10em / 14)` is a 10-pixel gap at 14-pixel text, and it follows the font size from there.

To resize, edit only the `font-size` line, whose default is `0.875rem`:

```css
font-size: 1rem; /* default is 0.875rem */
```

The `font` line also contains `0.875rem`, but you don't change the size there. Claude Platform OAuth is a Beta Service; expect possible changes, and note that it might not be suitable for production use.